Who on the team can connect an Idira Secure Workload Access (SWA) workload to the Claude API? It has to be someone whose Claude Console permissions allow creating every resource that Workload Identity Federation relies on. Something must register where the SWA tokens come from, something must match the workload that is allowed in, and the workload needs an identity to act as. Those are, in order, the federation issuer, the federation rule and the service account.